A developer adds a new origin to an MCP App's declarations, yet the website doesn't load in the view's `<iframe>` in Claude. For a directory connector (one listed in the Connectors Directory), declaring the origin is not sufficient. The origin stays unable to load until it is also allowed by the connector's Verified listing, which has to allow every origin that the app's embedded sites use.